Claude Fable 5.2 without subagents led both alternatives on Anthropic's internal defect-search benchmark, and it cost more than either. Across effort settings from `low` to `high`, it finished 1.6 to 5.9 points above Claude Opus 5.5 alone at `high`, at 1.5 to 2.4 times the cost. Measured against a setup with Claude Sonnet 5.5 subagents, its lead was 3.2 to 7.5 points and its cost was 2.2 to 3.4 times as much.